A company that pays a negotiated rate for Claude on Amazon Bedrock should not assume the same rate follows it to Claude Platform on AWS. Nothing moves across automatically between the two offerings, whether the deal is a negotiated discount or an AWS Marketplace private offer. The person to contact is the company's Anthropic account representative, who helps set up the commercial terms for Claude Platform on AWS.